**One of our engineers left a laptop on a train. Can I log her out of Claude without deleting her from our org? And I assume that only touches our organization's sessions?**

You can log her out and keep her membership, but the effect reaches further than you assume. The Claude API's Sign Out User endpoint, one of the beta Organization endpoints, signs a member out of Claude everywhere:

```
POST /v1/organizations/users/{user_id}/sign_out
```

It ends her sign-in sessions and removes her trusted devices wherever she uses Claude. That includes any other organizations she belongs to and individual plans, so her sessions outside your organization end as well. She is not removed from your organization by this call.